**Cleaning up listeners when a Zoom Video SDK for Web session ends**

Event handlers in a Zoom Video SDK for Web app can be removed at the moment the user leaves the session. The Zoom plugin's example detects that moment through the connection state 'Closed', which is reported in `payload.state` of the `connection-change` event. Only in that state does it tear down its listeners, by calling `destroy()` on `eventHandler`, the object created from its `ZoomEventHandler` class to hold the registered handlers.

```javascript
client.on('connection-change', (payload) => {
  if (payload.state === 'Closed') {
    eventHandler.destroy();
  }
});
```